Routines in Claude Tag react to a channel rule's self-hosted environment in two ways, depending on where they came from. A routine that Claude created in Slack is unable to start a new session on the rule's environment, so the run waits, and Claude posts nothing about it. Every other routine in a channel matching the rule's name pattern runs on the rule's environment, except when the routine has an environment of its own. Look through the matching channels for Slack-created routines before you choose an environment on the rule.